An owner's action was needed at launch before people on an Enterprise plan could talk with Claude from an Apple Watch. Anthropic's changelog says: "On Enterprise, it's off by default at launch, and an owner can turn it on." The feature that started out disabled in this way is Claude for Apple Watch, which separately isn't available to some organizations, including those that have enabled HIPAA.